# Before You Connect Claude to Microsoft Entra ID

Single sign-on (SSO) lets people sign in to Claude through their organization's identity provider. Microsoft Entra ID, formerly called Azure Active Directory, can serve as that provider for three kinds of Claude organization: Team plans, Enterprise plans, and Console organizations. A Console organization qualifies only if it has a parent organization.

The setup touches two systems, so it calls for administrative rights in both. On the Claude side, a Team or Enterprise plan requires the Owner or Primary Owner role, while a Console organization requires the Admin role. On the Microsoft side, the work requires the Global Administrator or Application Administrator role in Entra.

Domain verification comes first. The organization's domain must already be verified in Claude's Identity and access settings before the Entra configuration begins.

Those same Identity and access settings supply the values that Entra will ask for. A guided process called the WorkOS setup flow provides the Entity ID, the Reply URL (also called the ACS URL), and the credentials for SCIM provisioning. Contacting Support is not the way to obtain them. The location of the flow depends on the kind of organization:

| Organization | Where to start the setup flow |
|---|---|
| Team or Enterprise plan | claude.ai/admin-settings/identity |
| Console organization | platform.claude.com/settings/identity |

Start the SSO setup flow at the matching address and keep it open next to the Entra Admin Center while working through the configuration.